To attach checks to Claude Code events, Anthropic's standard plugin example uses a JSON file whose top-level keys are the event names `PreToolUse` and `Stop`. Under each key is an array of entries pairing a `matcher` with a `hooks` array, where every hook gives a `type`, a `prompt` or `command`, and a `timeout`.

```json
{
  "PreToolUse": [
    {
      "matcher": "Write|Edit",
      "hooks": [
        {
          "type": "prompt",
          "prompt": "Before modifying code, verify it meets our coding standards from the code-standards skill. Check formatting, naming conventions, and documentation. If standards aren't met, suggest improvements.",
          "timeout": 30
        }
      ]
    }
  ]
}
```

The file is `hooks/hooks.json` of the made-up `code-quality` plugin in plugin-dev (anthropics/claude-plugins-official).